`skill/templates/skill-template.md` is the skill template in the single agent loop kit, Anthropic's starter kit (GitHub repository anthropics/single-agent-loop-kit) for moving a multi-agent system toward one agent loop that loads skills and tools on demand. The file opens with YAML frontmatter holding `name` and `description`. A title section follows, then three headed sections. With the guidance text removed, the outline is:

```markdown
---
name: short-kebab-case-name
description:
---

# Name

## How to do it

## Rules and why

## Reference
```

The kit is a reference implementation that is not maintained and does not accept contributions.